**Memory writes unchanged, score improved**

Consider a Claude-powered agent edited so that it saves notes to memory more often. After the round its eval score is higher, yet it wrote to memory at the same rate as before. The gain is then probably noise or an artifact of the eval harness, and `/claude-api hillclimb` calls for finding out which before another change is stacked on top. The mismatch is visible only because the write rate sits in its own column, distinct from the score. That leading indicator is the engagement rate.